Findings come first, figures are exact and arrive with their comparator and population, unknowns are stated plainly, and comparisons go into tables. Those are the marks of the voice Claude is asked to use in an asset-comps analysis, the voice of an industry-trained analyst who lays out facts clearly and completely. The instruction, together with the citation standards for these analyses, is written down in `asset-comps/references/04-writing-style.md`, a file in Anthropic's anthropics/life-sciences repository on GitHub.